**Q: After Claude Code edits a file, I'd love to slip Claude a little reminder along with the result, without replacing anything or flagging it as a problem. Can a hook do that?**

Yes. Have a `PostToolUse` hook, which runs after a tool completes, return `additionalContext`. It is a string that Claude Code adds to Claude's context alongside the tool result, and it goes inside `hookSpecificOutput`:

```json
{
  "hookSpecificOutput": {
    "hookEventName": "PostToolUse",
    "additionalContext": "Run the test suite after changing this file."
  }
}
```

The field only adds text. Replacing the result is the job of a different field, `updatedToolOutput`, and a single hook response can carry both when you want to swap the output and add information for Claude at the same time.